Rafael automates tender responses for a construction supplier. His Python script chains several agents together by hand and polls in a loop to learn when something has happened. His SDK version dates from late April 2026.

Claude Managed Agents has features for these jobs, and a newer Anthropic Python SDK supports them. Version 0.100.0, released on 2026-05-06, added support for Managed Agents multiagents, outcomes, webhooks and vault validation. Multiagents relate to his hand-made chaining, and webhooks relate to his polling loop. Version 0.109.0, released on 2026-06-09, added support for Managed Agents deployments and environment variable credentials.

Rafael needs 0.100.0 or later for the first group of four. If he also plans to use deployments or environment variable credentials, his minimum rises to 0.109.0, which comes after both additions.